The regulatory-legal plugin in Anthropic's claude-for-legal repository keeps its practice profile and all matter data in one folder:

```
~/.claude/plugins/config/claude-for-legal/regulatory-legal/
├── CLAUDE.md
└── matters/
    ├── <slug>/
    └── _archived/
        └── <slug>/
```

`CLAUDE.md` at the top is the practice-level profile. Each active matter has its own folder at `matters/<slug>/`, where the slug is the matter's short name. Closed matters sit at `matters/_archived/<slug>/`, where they are readable but not active.